Over months, teams at a furniture retailer have added many packaged instructions to one shared agent. Dmitri, who looks after it, suspects that some take up space and never get used, but he has no figures.

For keeping a skill library healthy, the upkeep step (Step 5) of Anthropic's single-agent-loop-kit points to this command:

```
/skill-doctor
```

It shows what each skill costs in context and how often each one is used. The kit's instruction is to remove the skills that nobody loads. Dmitri should not drop them quietly, though. The kit notes that removing a skill changes what every task sees, so the removals belong in the round's single change, which gets its own variant and is compared with the last kept variant.